When a credential asks the Claude API for an operation that its organization or workspace is not permitted to perform, the request is refused. The place to look is the Console, where a developer checks what the organization has access to and how the workspace is set up. In code, this refusal appears as HTTP status 403 Forbidden, and the error body gives its type as `permission_error`.